Some inputs to a brewery's batch-review tool sit on disk, like the house recipe book. Others exist only as PHP variables, like tasting notes typed into a form. Both need uploading so Claude can read them. The `Anthropic\Core\FileParam` class in the Anthropic PHP SDK (0.43.0 or later, no beta header) has a method for each case when building the `file:` argument of a Files API upload:

```php
use Anthropic\Core\FileParam;

$recipes = $client->files->upload(
    file: FileParam::fromResource(fopen('recipes.txt', 'r'), contentType: 'text/plain'),
);

$notes = $client->files->upload(
    file: FileParam::fromString($content, 'notes.txt', contentType: 'text/plain'),
);
```

`FileParam::fromResource()` wraps an opened file handle. `FileParam::fromString()` takes data already in memory, followed by the file name. The wrapper matters for the disk case: an unwrapped `fopen()` handle causes a `TypeError`, and the plain string `'recipes.txt'` would be uploaded as the file's contents.